Hill-climbing on an eval, the iterative improvement process behind `/claude-api hillclimb`, begins at the point where eval-building ends. Eval-building gives a developer a way to measure a Claude-powered app. Hill-climbing assumes that this measurement already exists and concentrates on the next goal, which is moving a number that the eval reports by changing the app and measuring again.